**Q: After running a batch through the Redshift Data API, I fetch the rows using the `Id` the batch call returned. Right?**

Not quite: results are fetched per sub-statement. The `BatchExecuteStatement` action takes the connection fields plus a `Sqls` array and runs up to 40 statements as a single transaction:

```json
{"Sqls": ["CREATE TEMP TABLE tmp AS SELECT 1", "SELECT * FROM tmp"], "StatementName": "batch"}
```

The `Id` it returns is the parent. The redshift-api skill in Anthropic's claude-tag-plugins repository explains that calling `DescribeStatement` on the parent `Id` returns a `SubStatements[]` array. Each sub-statement has its own ID, which is the parent ID with a suffix of `:1`, `:2` and so on. `GetStatementResult` must be given the sub-statement's `Id` to fetch that statement's results.